Each entry in `items`, the list returned by the `anthropic_beta_skills` data source of the Anthropic Terraform provider (public beta), describes one skill with six read-only attributes: `id`, `display_name`, `latest_version_id`, `source`, `created_at` and `updated_at`. The last two are ISO 8601 timestamps. `created_at` records when the skill was created, and `updated_at` records when it was last updated.

```hcl
data "anthropic_beta_skills" "all" {}

output "created" {
  value = [for s in data.anthropic_beta_skills.all.items : s.created_at]
}
```